**Q: Where do I add an MCP server in Claude for Government? I can't find the screen.**

Model Context Protocol (MCP) servers are added as connectors, which are links between Claude and an external service that publishes tools. Go to **Settings > Config** and look under **Integrations** for the **Connectors** card. Opening that card lets you see connectors, and clicking **Add connector** starts a new one. This is a task for tenant administrators and organization owners. The level you are editing matters, because a new connector reaches the people whose settings you have open when you add it: the tenant, an organization, or one directory group.